**Matching printed output to the run that produced it**

To connect a finished script with its output, start from the ID of the `server_tool_use` block that held the code, such as `srvtoolu_abc123`. A later block in the Claude API conversation carries that value as its `tool_use_id`. Open its `content` and you find four fields next to the type: `stdout` with the printed text, `stderr`, `return_code` (0 in a successful sample run) and another `content`. The inner object is a `code_execution_result`, and the wrapper is a `code_execution_tool_result` block. Both appear when code completes in programmatic tool calling, which needs tool version `code_execution_20260120` or later.